# Reference: whose value is whose in connector sign-up with Claude

Sign-up with Claude from a connector (a Beta Service whose parameters can change during the beta) nests two OAuth requests. *Claude's request* arrives at your authorization server. *Your sign-in request* goes out to `auth.claude.com` to learn who the person is. Both have parameters with the same names, so this page sorts them.

After a person clicks **Continue with Claude**, the browser reaches your authorization endpoint like this:

```text
https://auth.example.com/authorize?response_type=code&client_id=CLAUDE_CLIENT_ID&...&idp_hint=claude
```

| Value | Belongs to | Handling |
| --- | --- | --- |
| `CLAUDE_CLIENT_ID` | Claude's request | The client ID that your server uses for Claude. It is not your OAuth app's client ID. |
| New random value | Your server | The key under which the browser session holds the validated request and the current time. Your pages carry it so that two open tabs stay separate. |
| `state` you send | Your sign-in request | The random value. |
| Redirect URI you send | Your sign-in request | The one that points to your authorization server. |
| `nonce`, code verifier | Your sign-in request | Stored under the random value. |
| `scope` | Your sign-in request | Omits `offline_access`. |
| Claude's `state` and `redirect_uri` | Claude's request | Used when you redirect back with your authorization code. |

No value from Claude's request may be reused in your sign-in request.

The `offline_access` omission protects an existing credential: a new sign-in that includes it can end your product's refresh token for that person. Ask for it when the person signs in from your product instead.

The final redirect is allowed only when the saved time is less than 30 minutes old. After the permission form, redirect with status 302 or 303, because a 307 forwards the form's contents to the client.